**Troubleshooting: a #REF! error is spreading through a workbook (Claude for Excel)**

**Symptom.** One cell shows `#REF!`, the Excel error for a broken cell reference, and cells on other tabs that depend on it are failing too.

**Tool.** Claude for Excel, the Claude sidebar for spreadsheets that comes with all paid plans.

**Step 1: see the scope.** Claude for Excel catches broken references and follows where they cascade. It shows every affected cell across sheets at once, so you know how far the damage reaches before you fix anything and don't have to hunt through tabs. It may raise errors unprompted: in the Claude Academy HR headcount planning tutorial, it flagged #REF! errors that the user hadn't asked about and mapped the cells they touched on three sheets.

**Step 2: ask about the specific cell.** The tutorial uses this prompt:

```
There's a #REF! error in cell E15 on the Headcount tab. What's causing it and can you fix it?
```

Claude traced that error to a deleted cell reference, then studied the pattern in nearby cells to work out what the value should be.

**Step 3: pick the fix.** Claude explains the root cause, lays out the options and leaves the decision to you. For cell E15, the choices were 0, 1 or a custom value.

**If you are unsure about a change.** Ask Claude to explain its reasoning before it edits the workbook.

**If the result looks wrong.** Undo with Cmd+Z or Ctrl+Z. Undo reverses most actions, though not necessarily all of them.